Linking Claude to an outside service can begin with a short request for details, for example the region where the user's account is hosted or a server URL. Only some connectors ask for this. The step that starts the process is on the connector's page in the Claude Connectors directory, where the button reads either **Connect to Claude** or **Add**. A Team or Enterprise member may not find that button if the connector hasn't yet been added for their organization.